A vinyl record collecting app loops over whatever Claude found online and prints each page title. Most days this works, but occasionally the loop crashes, and for very rare pressings it prints nothing at all.

Both symptoms come from the `content` field of the `web_search_tool_result` block that the web search tool returns in the Claude Messages API. The field has three shapes. A list of `web_search_result` blocks means the search found matches. An empty list means the search succeeded and matched nothing, which is not an error. A single object with `"type": "web_search_tool_result_error"` and an `error_code` means the search failed. This Python function reads the block as a parsed JSON dictionary:

```python
def describe(block):
    content = block["content"]
    if isinstance(content, list):
        if not content:
            return "No matches"
        return [result["title"] for result in content]
    return "Search failed: " + content["error_code"]
```